**Output and exit status of `claude plugin test`**

`claude plugin test`, which runs a Claude Code mod's tests, prints each test's name along with whether it passed; timings vary between runs.

```text
tests/first-mod.test.ts:
(pass) /tally reports the tool calls the mod has seen [22.87ms]

 1 pass
 0 fail
Ran 1 test across 1 file. [0.19s]
```

A failing test makes the command exit with status 1, which suits CI. Status 1 is also returned when your own mods can't load in the shell running the command. In that case it prints a line beginning `claude plugin test: hooks modules are turned off`, along with the reason.